Customers of a developer-docs generator report reference pages that end in mid-sentence. The publishing script ships everything that the bulk run didn't mark as failed.

That test is too loose. The generator uses the Message Batches API with Resumable Messages, a Claude API beta (header `resumption-2026-10-08`) that lets a request pause before Claude finishes its turn. A paused request is reported among the `succeeded` results, so `succeeded` doesn't always mean that the page is complete.

Before publishing, the script should open each `succeeded` result's message and read `stop_details`. When `resumption` is present there and its `type` is `available`, the request paused, and `token` holds the resumption token. That page is held back and continued in a new batch. A request can also stop early without a token, so a missing token alone doesn't show that the turn finished.